A wine shop's label scanner sends one throwaway request after every deploy, because the first scan tends to be slow. The developer assumes this settles the delay until the next release, yet a slow scan still turns up between releases.

The scanner uses structured outputs on the Claude API, where a JSON output schema defines the shape of Claude's reply. The API compiles that schema before Claude runs, and for a large schema this step can add latency. Compilation follows any change to the schema, including a small edit to a field's `description` such as fixing a typo. It can also happen again for a schema that hasn't changed at all, so a throwaway request guarantees nothing about later ones. The developer should leave the schema untouched between releases, treat description edits as schema changes, and set client timeouts that leave room for a repeat compilation.